Who does the linking for Claude in Microsoft Foundry depends on who uses Claude. If your customers reach Claude through a product that you run on Foundry, leave the Azure subscription unlinked and have your Anthropic account team link your Foundry organization. Otherwise, you enter the subscription's ID in Anthropic's Verification Portal, and an admin of the subscription runs a short setup. The result is a linked cloud account of the Azure subscription type, and Claude in Microsoft Foundry is the only platform it covers. Your organization still needs approval for each program.